**Was embedding AI in Claude artifacts a finished, general release when it launched?**

No, it launched in beta. On June 25, 2025, Anthropic announced the ability to embed AI capabilities directly into artifacts, the apps, tools and games that users create by describing an idea to Claude, and it said that this ability was available in beta. The capability is what turns an artifact into an interactive, AI-powered app, such as a flashcard app whose users choose a topic and generate their own cards. The beta label describes the status on the date of that announcement.